A housing nonprofit's operations director needs a 40-page annual report covering several programs. He worries about asking Claude for all of it at once and finding a wrong emphasis only when the whole thing is finished.

For a complex report, the better approach with Claude is to build in stages. He uploads the data and begins:

```
Analyze the data and create an executive summary with key metrics.
```

He reviews that result, then continues:

```
Now develop the program outcome sections with visualizations.
```

The last stage completes the report:

```
Add the financial overview and forward-looking goals.
```

Staged development gives him checkpoints. If the executive summary highlights the wrong achievements, he can redirect Claude at that point, before investing in full execution of the remaining sections.